`auto_raise.reverts_to` states what happens when an automatic raise on a spend limit is reverted, in responses from List Effective Spend Limits (`GET /v1/organizations/spend_limits/effective`, a beta Claude API endpoint for Claude Enterprise organizations only). Its variant with `type` set to `amount` applies when the member had a per-user limit before the raise, and the revert restores that figure:

```json
{
  "amount": "50000",
  "type": "amount"
}
```

The `amount` value is a string. The alternative variant has `"type": "inherited"` and removes the limit.